An analyst at a wind farm operator keeps a folder of small Python command-line tools and needs one more: given a Claude role, print what it grants. His first draft raised an error whenever a page held fewer rows than he had requested.

The Python SDK reads a Claude Enterprise custom role's permissions through the Admin API, using an Enterprise Admin API key with `read:members`:

```python
client = anthropic.Anthropic()

permissions = client.beta.organization.rbac_roles.permissions.list(
    "rbac_role_01CdEfGhIjKlMnOpQrStUv", limit=20
)

for permission in permissions:
    print(permission.action)
```

The row-count check should go. Rows for features that are not enabled for the organization are omitted, so a page can hold fewer than `limit` rows while `has_more` is `true`. A short page is therefore neither a fault nor proof that the list has ended. Code that handles pages itself should rely on `has_more`.